**OK, I've got my chunks and my embeddings from the Claude Academy RAG lesson, two separate lists. How do they get into the vector store?**

Step 3 of the retrieval-augmented generation (RAG) implementation in "Building with the Claude API" creates a store with the course's `VectorIndex` class, then walks both lists together and adds each pair. The Python looks like this:

```python
store = VectorIndex()

for embedding, chunk in zip(embeddings, chunks):
    store.add_vector(embedding, {"content": chunk})
```

`zip` lines up each embedding with the chunk of text it came from. `add_vector` receives the embedding first and a dictionary second, with the original text under the `"content"` key. Saving the text here lets a later search hand back readable passages instead of only numbers.